The `agent` object on `POST /v1/sessions` points a Claude Managed Agents session (beta `managed-agents-2026-04-01`) at an agent that already exists, and it appears with or without `version`. A cURL request that sets a session spend budget uses the first line below, and one that mounts a GitHub repo uses the second. Both requests also send `"environment_id": "env_abc123"` and `"async_tools": {"type": "enabled"}`.

```json
"agent": { "type": "agent", "id": "agent_abc123" }
```

```json
"agent": { "type": "agent", "id": "agent_abc123", "version": 1 }
```